**Q: How do I stop resending the whole history every turn with the Claude beta Messages API?**

Use a Thread, which is conversation state held by the server and described by `BetaMessageThreadParam`. On the first request, the create form asks the server to hold the conversation's state under the `id` of the response it returns:

```json
{"type": "create"}
```

On a later request, the continue form names the earlier response in `previous_message_id`:

```json
{"type": "continue", "previous_message_id": "<id of the previous response>"}
```

Continuing resumes from that previous response, so the request carries only the new turn's messages rather than everything said before. These two forms correspond to `BetaThreadCreateParams` and `BetaThreadContinueParams`, and the response has the same shape either way.